**When exactly does the Compliance API return 401 instead of that plain 404?**

In two situations. First, a key of an accepted type that does not authenticate gets 401 Unauthorized on every endpoint. The accepted types are the Compliance Access Key (`sk-ant-api01-...`) and the Console Admin API key (`sk-ant-admin01-...`). A 401 means the key is not recognized, has been deactivated or has expired, so re-enable or replace it and resend.

Second, these two endpoints return 401 `authentication_error` even when the key is missing or of the wrong type:

```text
GET /v1/compliance/organizations/{organization_id}/settings
GET /v1/compliance/organizations/{organization_id}/security_posture
```

On the other endpoints, a missing or wrong-type key produces the bare 404 `Not found`.